Hookify, the plugin for creating custom hooks from markdown rule files, is part of the Claude Code Marketplace. Its README says that the plugin should be auto-discovered when the marketplace is installed. For manual testing, the plugin is loaded by passing its directory to the `--plugin-dir` flag:

```bash
cc --plugin-dir /path/to/hookify
```